**Text typed after a subagent starts, and the check on its actions**

A Claude Code user may keep typing after a subagent has begun its work. As of version 2.1.359 (January 5, 2027), that later input was added to what is read when the subagent's actions are checked for safety, provided that Claude has messaged the running subagent. The improvement applied to sessions on third-party providers, and the feature whose safety check it changed is auto mode.